**Q: I run a small online shop. Am I right that the WhatsApp Business Skills plugin can draft the messaging steps for order updates and for following up after a sale?**

That's right. Automations.app's WhatsApp Business Skills plugin, listed in the Claude marketplace, includes a skill named `whatsapp-commerce-journeys`. According to the listing, it drafts WhatsApp Business ecommerce workflows for three purposes: order updates, support and post-purchase follow-up. Both things you mention are on that list, and support is the third. Automations.app describes these workflows as "consent-aware," and the verb it uses for the skill is "draft," so what the listing promises is a drafted workflow for your shop's messaging.